A platform engineer has set up an automatic check in Claude Code that runs the team's tests. When it fails, he copies the error text and pastes it into the session with "fix this." For runs he isn't watching, nobody is there to do the pasting.

His check is a Claude Code hook, and the missing detail is its exit code. A hook that exits with code 2 feeds the failure straight back to Claude:

```
exit 2
```

Claude reads that failure and fixes it without being asked, which removes the copy-and-paste step. He can use this in a stop hook, which runs the tests and refuses to end the turn on a failure, and in a post-tool-use hook, which lints and type checks after every edit.